**Troubleshooting entry: two error strings in Claude Science (beta)**

**Message: `Operation not permitted`**

*Where it appears:* on a Mac, when Claude Science runs code through **Run directly on this Mac** or remote control.

*Cause:* in these two modes, code runs inside a sandbox. To help protect the Mac, the sandbox blocks some of the file names that Mac apps use. A clone, an install, or a workflow can fail as a result.

*Fix when the failing step is `git clone`:* if the clone stops at a Mac app stored in the repository, ask Claude to fetch the rest of the repository and leave the app out.

*Fix when the failing step is Snakemake:* look at the name of the project folder first, and use one that doesn't end in `.app`. Next, check whether the workflow has a `resources` folder. If it does, replace `shadow: "shallow"` with `shadow: "full"`.

**Message: `does not provide upload-time metadata`**

*Where it appears:* in `pip` output during a Python install, referring to a package index.

*Cause:* some Python installs in Claude Science skip PyPI releases younger than seven days. This message means that `pip` can't check the age of the releases on the index it names.

*Fix:* ask Claude to try the install again.

**If the error persists**

Contact Claude support through the Help Center at support.claude.com/en/articles/9015913. Your request should include two things: what you asked Claude, and what Claude showed in response.